The owner of an Enterprise organization decided that everyone should check Claude's output before it is posted, and set that once for the whole company. A colleague in the marketing channel says the rule doesn't seem to hold there.

The setting is Claude Tag's `delegation_result_policy`, which governs whether members review results before Claude posts them for tasks that use a member's personal connectors. Its values are "choice", "review" and "direct", and it takes effect only on the Enterprise plan. Owners set it for the whole organization, on the organization-level agent. A value stored earlier on a workspace's or channel's agent can still apply there, which may explain the marketing channel.

One place to look is the Claude API's compliance activity feed, `GET /v1/compliance/activities`. If the channel agent's `ccr_agent_created` activity contains `delegation_result_policy`, that agent had its own value when it was created.